**My understanding is that `/ticket-triage` wants the category to reflect the underlying cause of a problem, even when the customer describes it differently. Have I got that right?**

You have. The best practices of the ticket-triage skill in Anthropic's customer-support plugin say to categorize a support ticket by its root cause and not just by the symptom the customer describes. The symptom is the behavior or error the customer sees, and the root cause is what produces it. The skill's category tips give a login example: if a customer can't log in because of a bug, the category is Bug and not Account, since "root cause drives the category". A complaint that sounds like an account problem is therefore filed according to what is actually broken.